**I figured the Fulfil connector was a lookup tool only, so Claude can read our ERP data but never change it. True?**

Not true. Answering questions is only part of what the Fulfil connector does; Fulfil's listing in the Claude marketplace says that "Claude can also do the work." Through the connector, Claude can confirm a sale, create a record or update an existing one, and move a document through its workflow. Those writes are bound by the same permissions and workflow rules that apply in the Fulfil app. The part the listing does describe as read-only is SQL against the Fulfil data warehouse, which is used for analysis.